A few hours instead of the days of development it would typically need: that was the time it took to build a sophisticated submission agent at a Brex company hackathon, as Anthropic reported on October 30, 2025. The builder was Hércules Gimenes of Brex's Product AI team, and he did it with the headless mode of Claude Code, the agentic coding solution from Anthropic.